Neighborhood reports in a real estate app sometimes arrive unfinished. Claude has looked up schools, transit lines and recent sales on the web, and then the response ends with no summary, although no error came back.

The `stop_reason` field of the Claude Messages API response explains it. Web search is a server tool, which the API runs on its own side in a sampling loop. That loop has an iteration limit, 10 iterations for each request by default, and reaching it produces `stop_reason: "pause_turn"`.

The report can still be completed. The app sends the response's `content` back unchanged as an `assistant` message, with the same `tools` and no user message after it, plus the container ID if the response includes a `container`. A request that enables Resumable Messages (beta) continues with its resumption token instead.